# Fewer prompts for designs and decks: Allow for this task and Always allow in Claude Desktop on 3P

Claude Desktop on third-party (3P) offers two answers that cut down repeated approvals when Claude works on designs and slide decks. They belong to different places, and both need version 20.3155.0 or later.

**Allow for this task** belongs to tasks. It can be chosen when Claude asks to create a design or a deck, to save one, or to upload a file to one. For the rest of that task, Claude doesn't ask again for the same kind of change, and this extends to any of the user's designs and decks. Limits apply to which files the choice covers and how long it lasts.

**Always allow** belongs to Code sessions. In **Manual** mode, Claude asks there before creating a design or a deck and before saving files to one, and scheduled runs in Code behave the same way. Small changes to an item need no approval once Claude has saved it in the session. The user can pick **Always allow** on the create and save approvals, and for saves it then includes files from the session's folders. Claude still asks before some changes, an image or font upload among them.

**Chats and scheduled runs in the Claude tab** need neither answer for creating and saving. In version 19.56994.0 or later, Claude can create and change designs and decks in runs of scheduled tasks, and in **Manual** mode it creates and saves them in these two places without asking. Prompts remain for some changes, such as uploading an image or a font, or adding a file directly from one of the user's folders.